**`$$` blocks for math in the Claude Code VS Code extension**

A `$$` block is the form to request when a formula in a response appears as raw LaTeX in the Claude Code VS Code extension. The symptom is code such as `\frac{a}{b}` in the place where an equation should be. First check that the extension is version 2.1.301 or later. After that, ask Claude to send the formula again, by itself, as a `$$` block.